To turn qPCR or PCR output into Allotrope format with a native allotropy parser, the Vendor enum value has to match the instrument. A .txt file from Roche LightCycler goes with `ROCHE_LIGHTCYCLER`. Bio-Rad CFX Maestro files in .csv or .xlsx go with `BIORAD_CFX_MAESTRO`. Applied Biosystems has two entries: `APPBIO_QUANTSTUDIO_DESIGNANALYSIS` for QuantStudio Design & Analysis (.xlsx, .csv) and `APPBIO_QUANTSTUDIO` for QuantStudio (.xlsx). These pairings are listed by instrument-data-to-allotrope, a skill in Anthropic's Bio-Research plugin.